Stateful sessions keep their transcripts until someone deletes them, and Zero Data Retention (ZDR) eligibility is absent except for self-hosted Managed Agents under Legacy ZDR. Those terms apply to multiagent orchestration in Claude Managed Agents, in which one agent coordinates others. Its beta, identified by the header `managed-agents-2026-04-01`, runs on Claude Platform on AWS, Claude Models on Google Cloud (Anthropic managed), the Claude API and Amazon Bedrock. On Bedrock, the `multiagent_20261001` type and advisor models are unavailable.